Create, get, update, cancel and complete are the five verbs attached to spend requests in a shopping plugin for Claude. Each verb has its own tool: `create_spend_request`, `get_spend_request`, `update_spend_request`, `cancel_spend_request` and `complete_spend_request`. This set of five is part of the Shop plugin, which is listed on the Claude marketplace and also provides cart, checkout and catalog tools.